Whichever actions you implement, a hand-written driver for Claude's browser toolset (beta, Python and TypeScript SDKs) must also report state: all tabs currently open, plus the changes since its previous report. Anthropic's Python example gets both from `backend`, a wrapper you write around a library such as Playwright:

```python
def _browser_state(self, context: BetaToolsetCallContext) -> BetaBrowserState:
    return BetaBrowserState(
        tabs=[
            BetaBrowserStateTabEntryParam(
                tab_id=tab.id,
                title=tab.title,
                url=tab.url,
                active=tab.id == self.backend.active,
            )
            for tab in self.backend.tabs()
        ],
        state_changes=self.backend.drain_changes(),
    )
```

That method is `_browser_state`. In TypeScript, the same report goes in the `browserState` constructor option.